A poller in the docker-memory demo of Anthropic's claude-quickstarts repository serves one session at a time. The `ant` CLI stops a work item as soon as its `--on-work` script returns, so the demo's `on-work.sh` stays attached to the container until the container exits. For concurrent sessions, run `./start.sh` in more terminals or on more hosts. The self-hosted environment is a queue and spreads sessions across them.